A code review of a Claude refusal handler should check what else travels with the credit token. If the retry sets the `fallbacks` parameter, the token can't go on that request. If the request turns on `resumption` for Resumable Messages, the token can't be sent there either, and the resumption token provides the same credit instead. Both limits apply to `fallback_credit_token`, the parameter of the Messages API's fallback credit beta that makes retrying a refused request on another model cheaper.